**Sizing exercise: summarizing an incident archive with Claude Mythos 5**

An incident response team holds 333k words of post-incident write-ups and wants one long review of them from Claude Mythos 5.

*Step 1: convert words to tokens.* On the current Claude tokenizer, introduced with Claude Opus 4.7, 1M tokens is roughly 555k words (or 2.5M Unicode characters). The archive is therefore about 600k tokens. The older ratio, about 750k words per 1M tokens on models before Claude Opus 4.7, would suggest only 444k tokens and understate the size. The estimate of roughly 150k words for 200k tokens works out to that same older ratio.

*Step 2: check the input.* About 600k tokens fits within the 1M-token context window. Network diagrams can be attached too, since the model takes text and images, though it answers in text only.

*Step 3: check the output.* The team first asks for 200k tokens, which exceeds the 128K maximum of the synchronous Messages API. The Message Batches API allows up to 300k output tokens with the beta header `output-300k-2026-03-24`, but only on Claude Opus 5.5, Opus 5, Sonnet 5.5, Sonnet 5, Haiku 5.5, Opus 4.8, Opus 4.7, Opus 4.6 and Sonnet 4.6. Claude Mythos 5 is not listed, so the team plans for 100k output tokens.

*Step 4: price the text.* At the base rates of $10 per million input tokens and $50 per million output tokens, input is $6 and output is $5, for $11 in total. The Batch API discounts both sides by 50%, which gives $5.50.